Before launching paid yoga sessions over video, a team lead wants a brief checklist to confirm that strangers can't mint their own way into a class.

The Video SDK authorization reference in the partner-built Zoom plugin for Claude pairs three practices with three mistakes for Zoom Video SDK, whose users join with JWT (JSON Web Token) signatures. Generate signatures server-side, and don't expose the SDK Secret in client code. Use short expiry times, not long-lived tokens; the reference's own example expires 10 seconds after generation. Validate the user before generating a signature, and don't generate one for unauthenticated users.

The lead checks each point against the code: the secret appears only on the server, the `exp` (expiration) claim is set close to the current time, and the signing code runs only after the member has been validated.